**I assume the data plugin's `/build-dashboard` command only cares about which metrics I want. Is that all it works out up front?**

No, metrics are one of five things. In Anthropic's Data Analyst plugin (anthropics/knowledge-work-plugins), the `/build-dashboard` skill has Claude determine these requirements before building:

- **Purpose**: executive overview, operational monitoring, deep-dive analysis or team reporting.
- **Audience**: who will use the dashboard.
- **Key metrics**: which numbers matter most.
- **Dimensions**: what users should be able to filter or slice by.
- **Data source**: a live query, pasted data, a CSV file or sample data.

This is the first step of the skill's workflow, and it comes ahead of gathering the data and designing the layout.